**Short-answer practice: defaults, keys and retention for Claude workspaces**

**1. A workspace uses a Claude model that requires 30-day data retention, and nobody has changed its storage setup. Where does its data live?**

On Anthropic-managed storage, meaning storage that Anthropic runs. The **Anthropic managed** card in the Claude Console is the default for models with that retention requirement, and workspaces on the card use this storage.

**2. Which key encrypts that workspace's data?**

An Anthropic-managed key, which applies whenever the customer hasn't attached a key. The other choice is a customer-managed key (CMEK), kept in the customer's own key management service. A full answer adds the warning: attaching a key is permanent and turns off some features.

**3. The workspace is eligible for Enterprise Frontier Safeguards (EFS, in beta) but stays on the card. What can it still control, and what is that called?**

Enterprise Data Controls. The workspace can use a CMEK and, on Claude Platform (the Claude API, set up in the Claude Console), turn off Anthropic Human Review, the review of automated findings by a small Anthropic team.

**4. With both controls applied, may the administrator label the workspace "ZDR"?**

No. Anthropic still stores the Sealed Safety Data (encrypted prompts, responses, and model reasoning), so the setup is neither EFS nor Zero Data Retention.

**5. Define Legacy ZDR, including its exception.**

Legacy ZDR is Zero Data Retention with real-time safeguards and without automated safety monitoring, the systems that look for misuse patterns across many requests. After the API response is returned, Anthropic doesn't store prompts or responses, except where needed to comply with law or combat misuse.